**Worked example: prompt caching on both sides of Claude Haiku 5.5's 100,000-token line**

Claude Haiku 5.5 has two price tiers, selected by prompt length, and its prompt caching rates follow the tier. Prompt caching stores a prompt prefix (a cache write) so later requests can reuse it (a cache hit). Cache reads and writes count toward a request's prompt length on a model priced this way.

| Per million tokens (MTok) | Up to 100,000 tokens | Over 100,000 tokens |
|---|---|---|
| Base input | $0.10 | $0.50 |
| 5-minute cache write | $0.125 | $0.625 |
| 1-hour cache write | $0.20 | $1 |
| Cache hit or refresh | $0.01 | $0.05 |
| Output | $0.50 | $2.50 |

**Case A: an 80,000-token product catalog plus a short question.** The prompt stays in the lower tier. As ordinary input the catalog costs $0.008. Writing it to the 5-minute cache costs $0.01, writing it to the 1-hour cache costs $0.016, and each hit costs $0.0008.

**Case B: the catalog grows to 150,000 tokens.** The prompt now falls in the upper tier. Ordinary input costs $0.075, a 5-minute write $0.09375, a 1-hour write $0.15, and each hit $0.0075. Output also moves from $0.50 to $2.50 per MTok.

Within either tier the ratios match: a 5-minute write is 1.25 times base input, a 1-hour write is 2 times, and a hit is 0.1 times. The write multipliers apply across Claude models, but the hit multiplier does not. It is 0.05x on Claude Opus 5.6, Claude Opus 5.5, Claude Sonnet 5.6 and Claude Sonnet 5.5, and 0.025x on Claude Fable 5.2, Claude Mythos 5.2, Claude Fable 5.1 and Claude Mythos 5.1. Every other model, Claude Haiku 5.5 included, uses 0.1x.